### Gaps to close before relying on a minimal tool loop

A built-in or MCP tool call paused for approval gets no answer from a Python loop that only looks at custom tool calls in Claude Managed Agents. The fix is a branch that sends `user.tool_confirmation` for `agent.tool_use` and `agent.mcp_tool_use` events whose `evaluated_permission` is `"ask"`. Other gaps remain in the basic loop that switches on `event.type` and `event.evaluated_permission` for `agent.custom_tool_use`. Lost connections and process restarts are not recovered. An error in a tool or in a send stops it. An interrupt that closes a call before the tool begins, for instance during approval, does not prevent execution.